**Q: We've put years into detection engineering and scripted automation. Doesn't Panther's founder consider the alert problem basically solved by that?**

No. Jack Naglieri, founder of the cloud security monitoring platform Panther, credits detection engineering with only part of the job. In Anthropic's case study on Panther he says: "While detection engineering helped tame the noise, we still have a fundamental challenge: analyzing massive volumes of security signals at human speed." He also separates conventional automation from AI agents: "Traditional automation follows predetermined paths, while AI agents can adapt, learn, and make informed decisions based on the broader context and history of your environment." Panther's own AI agent is powered by Claude in Amazon Bedrock.